Under the `mcp` key of a self-hosted Claude Managed Agents settings file, `allowed_hostnames` names every Model Context Protocol (MCP) host that the server may contact. MCP servers supply agents with tools for other systems. The list has no entries on a new server, so no MCP connection happens until an administrator adds a host and applies the change:

```yaml
mcp:
  allowed_hostnames:
    - mcp.example.com
```

Any host missing from `mcp.allowed_hostnames` stays unreachable.